**`effort` does not depend on thinking**

Claude's `effort` parameter acts on every output token of a response, so it takes effect whether thinking is active or not. The tokens it touches include text and explanations, tool calls with their function arguments, and thinking when there is any. With no thinking in the response, a lower level in the Claude API still spends fewer tokens and still leads to fewer, terser tool calls. On a supporting model such as Claude Opus 5.6, the level is set in the Messages API through `output_config.effort`.